`external_key_id` is an optional String argument of the `anthropic_workspace` resource in the Anthropic Terraform provider. It holds the ID of a customer-managed encryption key (CMEK) configuration to use for the Workspace. When it is set, data stored for that Workspace is encrypted with the referenced key. Key configurations are created with the External Keys API, and the argument can be set only if CMEK is enabled for the organization.